Lazy AI lets business teams modify and tailor systems to their needs without relying heavily on engineering resources, according to Anthropic's case study of the Claude-powered app-building platform. CEO Peter Szalontay gave his own example: "As a product manager, I didn't have time to relearn how to code. Now I'm able to independently prototype my software projects without bugging our engineers."